Starting from an empty folder, Ravi needs a container image for the service that his startup's Claude Code runners will register through.

Anthropic's example Dockerfile for the self-hosted Agent Proxy (public beta) covers it. It starts from `debian:bookworm-slim`, installs `ca-certificates` and `curl`, and downloads Claude Code to `/usr/local/bin/claude`. It creates user `agent-proxy` with UID 10001, its own group, and home `/var/lib/agent-proxy`. The entrypoint starts the proxy.

```dockerfile
FROM debian:bookworm-slim
ARG CLAUDE_CODE_VERSION
RUN apt-get update && apt-get install -y --no-install-recommends ca-certificates curl \
 && rm -rf /var/lib/apt/lists/*
RUN curl -fsSL "https://downloads.claude.ai/claude-code-releases/${CLAUDE_CODE_VERSION:?set with --build-arg CLAUDE_CODE_VERSION}/linux-x64/claude" \
      -o /usr/local/bin/claude && chmod 755 /usr/local/bin/claude
RUN useradd --uid 10001 --user-group --create-home --home-dir /var/lib/agent-proxy agent-proxy
ENV DISABLE_AUTOUPDATER=1
USER 10001:10001
ENTRYPOINT ["/usr/local/bin/claude", "self-hosted-agent-proxy", "run"]
```

Ravi saves it on a Linux or macOS machine with Docker and passes a `CLAUDE_CODE_VERSION` of v2.1.352 or later. For Arm nodes, he changes `linux-x64` to `linux-arm64`.